**Repeated `client.query()` calls on one `ClaudeSDKClient` (Python Agent SDK)**

Calling `await client.query(...)` several times within a single `async with ClaudeSDKClient() as client:` block produces a multi-turn conversation in the Python Agent SDK. Each call gets its own `receive_response()` loop afterward. Because the session retains the previous context, the phrase "that city" in the second question below refers back to the first exchange.

```python
import asyncio
from claude_agent_sdk import ClaudeSDKClient


async def main():
    async with ClaudeSDKClient() as client:
        await client.query("What's the capital of France?")
        async for message in client.receive_response():
            print(message)

        await client.query("What's the population of that city?")
        async for message in client.receive_response():
            print(message)


asyncio.run(main())
```